# Migration note: removed and renamed Claude Code commands

Older notes and habits may mention three Claude Code commands that have since been removed or renamed. Each has a current replacement.

## `/ultraplan <prompt>`: removed

This command used to send a planning task to a cloud session so that you could review the result in your browser. It has been removed, and plan mode is the replacement. Before a large change, `/plan` has Claude write a plan.

## `/vim`: removed in v2.1.92

The ability to change editing modes remains. To toggle between the Vim and Normal editing modes, open `/config` and go to Editor mode.

## `/extra-usage`: now `/usage-credits`

`/usage-credits` is the command to run when you hit a limit, either to configure usage credits or to request them. What happens depends on your access and your terminal:

- Ordinarily it opens your usage-credits billing settings in the browser.
- For Team and Enterprise members without billing access, it sends a usage-credits request to their admin from the CLI.
- At a terminal where no browser can open the page, such as an SSH session, it prints the URL. Printing the URL requires Claude Code v2.1.205 or later.

## Summary for updating team notes

| Old instruction | Current instruction |
|---|---|
| Run `/ultraplan <prompt>` | Use plan mode |
| Run `/vim` | Use `/config` → Editor mode |
| Run `/extra-usage` | Run `/usage-credits` |